A graduate student uses Claude Code for her thesis repository and for several side projects. She wanted Claude to stop remembering things automatically in the thesis project, so she flipped the switch off. It didn't take effect there, since that project had its own setting, and she couldn't tell which of her projects the switch applied to anyway.

The control is the Auto-memory switch, found by typing `/memory` in Claude Code. Version 2.1.359, released January 5, 2027, improved it in two ways. The switch began saying which projects it covers, so its reach is visible before she changes it. Turning it off also started working in a project that has its own setting. She can check her version with `claude --version`, open `/memory` in the thesis project, read what the switch covers and turn it off.